**Do I need a separate server for each kind of custom tool in the Claude Agent SDK? I have a database lookup, a wrapper around our API gateway, and something that renders images.**

One server is enough. Custom tools in the Claude Agent SDK are your own functions that Claude can call, and they live in an in-process MCP server created with `create_sdk_mcp_server` in Python or `createSdkMcpServer` in TypeScript. That server can hold a database tool, an API gateway tool and an image renderer side by side. In TypeScript, list them all in the `tools` array, where each entry is a tool you defined with `tool()`:

```typescript
const appServer = createSdkMcpServer({
  name: "app",
  version: "1.0.0",
  tools: [databaseTool, gatewayTool, imageRenderer]
});
```

Then pass `appServer` to `mcpServers` in the options of `query()`.